On Monday a language school's lesson-planning plugin had a new version held back until its content scan finished. That afternoon a developer's script pointed teachers at an older build. By Wednesday the new version has still not reached anyone, and the developer suspects it was discarded.

It still exists. In the Claude Enterprise Plugins API, every successful change of the served version (the version members receive) cancels any wait on the plugin. The waiting version stays stored, but it is served only if someone chooses it. In Python, with `write:plugins`, find its ID in the version list and select it:

```python
client = anthropic.Anthropic()
plugin_id = "plugin_01Hq3vX8kZcN2mB7pR4tY9wL"

for version in client.organization.plugins.versions.list(plugin_id, limit=50):
    print(f"{version.id}: {version.manifest_version}")

client.organization.plugins.update(
    plugin_id, served_version_id="pluginver_01Jd5sK2nQ8wE4rT6yU1iO3p"
)
```

Listing needs `read:plugins`. With content scanning on, the chosen version must be one that members can be served.